**How a URL-based MCP server appears in Managed Agents responses**

An MCP server connection that is based on a URL shows up in responses from the beta Claude Managed Agents API as a small object. It carries `type: "url"` alongside a `name` string and a `url` string, as in the example below with placeholder values. The name of this response object is `BetaManagedAgentsMCPServerURLDefinition`.

```json
{
  "type": "url",
  "name": "example-server",
  "url": "https://example.com/mcp"
}
```